**How much work reading MCP headers takes in each framework**

A Go net/http server reads a header with `r.Header.Get()` and an ASP.NET Core server with the `[FromHeader]` attribute, both easy. Express on Node.js exposes `req.headers` just as readily, though the routing logic must be custom. The Python frameworks ask for more: custom middleware in Django, and middleware or decorators in Flask. This comparison describes header-based routing for Model Context Protocol servers on the Streamable HTTP transport, as assessed in SEP-2243, which was created 2026-02-04 and is kept in Final status as a historical record.